**Reading the first email closely and skimming the rest**

Business owners reviewing an outreach sequence tend to study the opening message and only glance at how the follow-ups are shaped. That habit is the reason given for a presentation rule in Anthropic's small-business plugin: Claude lays out the complete text of the first message, then summarizes each later one by subject line and angle, and nothing enters the send queue until the owner has seen the whole sequence. The rule belongs to the outreach-composer skill, and the format it follows is defined in `reference/output_template.md`.